**Q: I've always fed AI tools a large refactor one file at a time. Is that the fastest approach in Claude Code too?**

If you want the work parallelized, drop the file-by-file habit and describe the whole job at once. Claude Code can spin up subagents, which are specialized agents that work in parallel on large jobs like multi-file refactors, and a single request that covers everything lets it split the work that way. For example:

```
update every API call in src/ to use the new client
```

Claude often starts subagents on its own for a job like this, and their work doesn't clutter your main conversation.